**If I add Inductive Bio to Claude, I get all of their ADMET models, correct?**

No. The Inductive Bio MCP server in the Claude marketplace gives access to Inductive Bio's models for two physicochemical properties: LogD, which is lipophilicity, and pKa, which is acid/base ionization. ADMET stands for absorption, distribution, metabolism, excretion, and toxicity, and Inductive Bio's full suite of ADMET models is broader than these two. To get access to that full suite, you need to reach out to Inductive Bio at https://www.inductive.bio/book-a-demo.